**Reference sheet: build coordinates for the Anthropic Java SDK**

One artifact, `anthropic-java`, installs the SDK for calling the Claude API from Java. Its group is `com.anthropic` and the version used here is 3.24.0.

Gradle expresses it in one line:

```groovy
implementation("com.anthropic:anthropic-java:3.24.0")
```

Maven expresses the same coordinates as XML:

```xml
<dependency>
    <groupId>com.anthropic</groupId>
    <artifactId>anthropic-java</artifactId>
    <version>3.24.0</version>
</dependency>
```

A project that reaches Claude through a cloud platform declares a second artifact. Two rules govern it. It is added beside `anthropic-java`, which stays in the build, and it carries the same version number, so a build on `anthropic-java` 3.24.0 uses 3.24.0 for the platform artifact as well.

| Artifact | Note |
|---|---|
| `anthropic-java-vertex` | Vertex |
| `anthropic-java-bedrock` | Bedrock |
| `anthropic-java-foundry` | Foundry |
| `anthropic-java-aws` | Claude Platform on AWS |
| `anthropic-java-google-cloud` | Claude Models on Google Cloud (Anthropic managed); beta |

Two pairs in the table are easy to confuse. Claude Platform on AWS has its own artifact, `anthropic-java-aws`, which is separate from `anthropic-java-bedrock`. In the same way, `anthropic-java-google-cloud` serves Claude Models on Google Cloud (Anthropic managed) and is separate from `anthropic-java-vertex`. The `anthropic-java-google-cloud` artifact is in beta.

Code that uses the `GoogleCredentials` class imports it from a Google package, not from a `com.anthropic` one:

```java
import com.google.auth.oauth2.GoogleCredentials;
```